An `ant` CLI configured for Claude Models on Google Cloud (Anthropic managed) may still pick another credential. Four kinds of setting can win over the Google Cloud ones: an API key, an authentication token, a configuration profile, and Anthropic's federation variables. Leave the competing ones unset before running a command. To verify the result, run the command below, repeating any flags you used to provide the Google Cloud settings, and look for `(active)` on the `Google Cloud` row.

```bash
ant auth status
```